Astronomers at an observatory query a telescope-booking server from Claude. The developer wants to know which encryption key applies to the tool calls and their results, and keeps hunting for a switch in the private connection's settings.

The answer comes from a different place. For a Claude Enterprise MCP tunnel, the path from Anthropic to MCP servers (tool servers) in an organization's network, MCP requests and responses follow the key coverage of the Claude product that sends them. That is separate from the tunnel's own stored data: with customer-managed encryption keys, the organization's key encrypts tunnel names and CA (certificate authority) certificates added while the key is active, and Anthropic's key encrypts token names, certificate fingerprints and connector URLs. The developer should identify which Claude product the astronomers use and look up that product's key coverage.